Hana manages social posts for a cycling club and suspects that posts opening with a question draw more responses. Her earlier attempts to check changed the photo, the timing and the wording all at once, so the results told her little.

She could turn to social-editorial-experiment, part of the Social Posts Skills - Automations.app plugin listed in the Claude marketplace. The listing says this skill designs a practical organic social content experiment with three elements: one controllable editorial variable, an outcome contract and honest interpretation limits. The variable is the single thing Hana chooses to change, here the opening line. The outcome contract is the listing's term for the part of the design that concerns the result, and the interpretation limits cover how far that result can be read. Holding to one variable deals directly with the flaw in her earlier tries.